**Rerunning an old eval and trusting the comparison**

Picking up a Claude API eval after a long gap raises the question of whether new scores can sit beside old ones. If the grader changed in between, they cannot. An eval that holds up across such gaps has its dependencies pinned, its environment specified, and its cases versioned jointly with its grader. These practices make up the harness requirement of being reproducible over time.